**Q: Writing test fixtures for the Claude Tag API. What exactly comes back if I try to allow a host that our organization has locked down somewhere the API can't touch?**

You get status `400`, the code `credential_host_restricted` in `error.details.error_code`, and this message:

```text
match.hosts: a network rule of the organization that this API cannot change blocks requests to a host
```

"Network rule" here means a domain entry, a Bundle rule that allows or blocks hosts. The error appears when your request allows a host that your organization blocks with an entry the API can't change. Two examples are a read-only entry and an entry in a Bundle that the API can't change. The Claude Tag API is in beta and is available to Claude Enterprise organizations only.